One true-or-false column named "approved" tracks each client of a catering-proposal generator. The developer flips it to true as soon as a client's name appears in the file from Anthropic, and wonders whether that is enough.

It isn't, because Enterprise Frontier Safeguards (EFS) on Claude Platform has three distinct stages. First, a customer who has a direct agreement with the platform and appears on Anthropic's eligibility list is eligible, but the list grants no approval. Second, the platform marks that customer's user profile as eligible. Third, Anthropic decides, usually within seconds, and it can still decline a customer who was marked.

The single column should become three facts: matched, marked and approved. The last one comes from `programs.efs.status` on the user profile, where `active` means approved, `pending` means not decided, and `rejected` means declined or withdrawn.